Which beta does a request opt into when agents are listed through the `ant` CLI? The Claude API keeps agents in beta, and `ant` chooses the matching `anthropic-beta` header for `ant beta:agents list` without being told. Tracing the command with `--debug`, which prints the HTTP request to stderr, shows the value it sends by default: `managed-agents-2026-04-01`.

```bash
ant --debug beta:agents list
```